**Q: I was about to write my own class for accumulating messages with the Anthropic Java SDK. Does it already ship something like that?**

It does. Version 0.9.0 of the Anthropic Java SDK, released on 2025-03-25, added a message accumulator helper to the client, so check that before building your own. The same release added two other things. One was an SSE exception type, where SSE stands for server-sent events, a format for streaming data over HTTP. The other was a set of convenience methods for some response headers. Those methods were added for some headers only, not for all of them. Versions 0.8.0 and older predate all three additions.